A tool's own output can imitate the `[Text from file ...]` header that Compliance API transcripts put on connector text passed through a file, so the header by itself doesn't show where the text came from. Claude Enterprise reviewers of remote (cloud) sessions can verify one of the two entry types. Saved connector results offer nothing to compare against. For text sent to a connector, choose an entry that wasn't truncated, drop its first line, and hash the remaining UTF-8 text with SHA-256. A match with the hash in the `sha256:<hash>:<path>` reference in `input` confirms the sent text.